**PowerShell variable reported as read-only**

*Claude Code complained that a variable in its PowerShell command is `read-only in PowerShell in any letter case`. Can't I just have it change the capitalization so it counts as a different variable?*

Changing the capitalization won't help. The phrase "in any letter case" means that the name is read-only whether it is written in uppercase, lowercase or a mix. Ask Claude to rename the variable to a different name altogether:

```text
That variable is read-only in PowerShell. Rename it and run the command again.
```

Renaming is the fix wherever you run Claude Code, whether that is the CLI, the Desktop app or a cloud session.